# Troubleshooting: 400 errors and dropped thinking on Claude Fable 5.1

These entries cover Messages API problems that can appear after moving to Claude Fable 5.1 (`claude-fable-5-1`).

**Symptom: a request that forces tool use returns a 400 error.**
Claude Fable 5.1 and Claude Mythos 5.1 do not support the `tool_choice` types `any` and `tool`. The types `auto` and `none` work as before. If the forced choice was there to guarantee tool inputs that conform to a schema, use strict tool use or structured outputs instead.

**Symptom: a later turn returns a 400 error after the system prompt was edited.**
A thinking block holds the model's reasoning from an earlier turn, and sending it back in the history is called replaying it. On Claude Fable 5.1, the API checks that nothing before a replayed block has changed. An edit to `system`, `tools`, or an earlier message fails this check, and the replay returns a 400 error for accounts that are new on or after August 31, 2026. On Amazon Bedrock and Claude Models on Google Cloud (Google managed), whether an account counts as new goes by its first use of any Claude model there. Find the code that rewrites earlier parts of the request and keep that content unchanged.

**Symptom: earlier reasoning is lost after switching to an older model.**
Thinking blocks from Claude Fable 5.1 and Claude Mythos 5.1 are preserved only for the model that produced them or a newer one. The API drops a block replayed to an earlier model.

**Diagnosing and controlling thinking blocks.**
Send the `thinking-binding-controls-2026-08-01` beta header. Responses then report dropped blocks in an `input_transformations` field. The same header lets you set `prefix_mismatch_behavior`, which chooses between rejecting and dropping blocks that fail the unchanged-prefix check.